Tool definitions take up space in a Claude model's context window, and so does everything else in a Claude API request. The system prompt counts, as does each entry in `messages`, including tool results, images and documents. The window is not limited to input: the output Claude generates for the current turn, extended thinking included, uses it as well.